A build engineer keeps a Java dashboard showing which commit each of her company's Claude plugin catalogs last synced. After bumping the SDK, several accessor and type names stop resolving, although the data they describe has not gone anywhere.

Anthropic Java SDK 3.22.0, released 2026-12-14, changed how certain names are spelled. Names for the `gitlab` plugin marketplace source and the `cli` component type began following each language's spelling of GitLab and CLI. Names containing the word sha began following each language's spelling of SHA. Those are `commit_sha` and `last_sync_read_sha` on plugin marketplaces, and `sha` on the beta Managed Agents commit checkout.

She finds the places where her code refers to these five names and updates them to the Java spellings in 3.22.0. Code that uses the beta Managed Agents commit checkout needs the same check, even if it never touches plugins.